**Office-hours notes: a developer returning from older Claude models meets Claude Mythos 5.1**

A developer who had last worked with earlier Claude models came in after her organization was verified for `claude-mythos-5-1`. These notes record what we covered.

Her old code set `budget_tokens`, so we started there. That setting belongs to extended thinking, the manual mode of earlier models. Claude Mythos 5.1 works with adaptive thinking, where the amount of thinking is the model's decision and the effort parameter guides it. The mode is always on for this model, and effort defaults to `high` on the Claude API. Claude Fable 5.2, Claude Opus 5.6, Claude Sonnet 5.6 and Claude Haiku 5.5 use adaptive thinking as well.

Next she wanted the limits. The model reads text and images and writes text. Its context window holds 1M tokens, and a synchronous Messages API response can reach 128K tokens.

She had mixed up the release date with the knowledge date, so we separated them. Anthropic released Claude Mythos 5.1 on September 1, 2026, while its training data cutoff and its reliable knowledge cutoff both fall in June 2026. The lifecycle status is "Active (verification required)", and Anthropic has committed to a retirement date not sooner than September 1, 2027, one year after release.

Her last question was whether she had picked the newest option. She had not: Claude Mythos 5.2 is the current Mythos model, and Claude Mythos 5.1 came before it. She had searched for a separate Mythos migration guide, and we pointed her to the Claude Fable 5.2 migration guide, which contains the part on what changes when moving from Claude Mythos 5.1 to Claude Mythos 5.2.